**Q: Anthropic C# SDK, which `using` gets me the client?**

Use the root namespace, `Anthropic`. In the official C# SDK for the Claude API, it contains `AnthropicClient` along with the top-level options:

```csharp
using Anthropic;
```

That directive covers the client, but request and response types live elsewhere. Non-beta types such as `MessageCreateParams` and `TextBlock` are in `Anthropic.Models.Messages`, and their beta-endpoint equivalents are in `Anthropic.Models.Beta.Messages`. A file that creates the client and also builds a non-beta Messages API request therefore needs both `using Anthropic;` and `using Anthropic.Models.Messages;`.